An empty `default_source_urls` list on a Claude Code agent's creation event does not prove that the agent has no default repositories. The Claude API's compliance feed at GET `/v1/compliance/activities` drops any repository entry that it cannot safely show as a URL free of credentials, and it reports how many it dropped. If that number is above zero, repositories were granted and are simply not shown; only when it is zero does the empty list mean none were granted. The number is `omitted_source_url_count` on the `ccr_agent_created` activity.